Jessica Nkosi, an IT administrator, keeps an internal list of what each add-on to Claude can call. The sales team has asked to use a law firm's contract review service, and she needs the exact names for her list.

The General Legal connector for Claude provides eight tools:

```
confirm_upload
download_contract
list_contracts
list_deals
list_thread_messages
reply_to_thread
start_deal
upload_document
```

General Legal, the law firm behind the connector, publishes these names in its Claude marketplace listing. Alongside them, it describes what users can do: start a matter from a question or a document, securely upload contracts and documents, track review status across matters, message their attorney in the matter thread, and download reviewed, released versions. Jessica can record the eight names exactly as shown, all in lowercase with underscores, from `confirm_upload` to `upload_document`.